**Returning to a Claude Code session by name**

To come back to a particular Claude Code session, a user can label it with `/rename` and later resume it by that label, running `claude --resume <name>` from the terminal or `/resume <name>` in the REPL. Anthropic calls this named session support. It shipped in Claude Code 2.0.64 alongside support for `.claude/rules/`, whose details are at https://code.claude.com/docs/en/memory.